**Does Anthropic get a copy of our OpenTelemetry export from Claude Desktop?**

It doesn't. In a deployment managed with the Enterprise Admin Console, the OpenTelemetry export goes only to the collector that you configure, and Anthropic doesn't store it. You set the collector on the **Telemetry & updates** page, and it must use an `https://` endpoint.

Don't confuse this export with Claude Desktop's own telemetry. Crash and error reports and product analytics are a different stream, which Anthropic does store unless you turn them off on that same page. In Claude Desktop 20.3155.0 or later, certain data terms, such as zero data retention, also stop crash and error reports.